Dimitra Kowalczyk maintains an internal tool that sets up a separate area of Claude Platform for each product team. After each setup she opens the Anthropic Console and copies the new area's identifier and color into a spreadsheet by hand. That step is unnecessary, because the Claude API's beta Create Workspace endpoint, `POST /v1/organizations/workspaces`, answers with a `BetaWorkspace` object that already holds those values. Her script can read `id` for the Workspace's ID, `name` for its name, and `display_color` for the hex color code that stands for the Workspace in the Anthropic Console. The object's `type` field never varies: for a Workspace it is always the string `"workspace"`, so her code can check it to confirm what kind of object came back before saving anything.